A founder running a recipe-costing website had read that people could log in to some tools with the account they use for Claude. He was thinking about his own site's login screen and assumed the option worked only inside Claude's chat.

It reaches further than that. Anthropic's December 16, 2026 announcement of the Sign in with Claude beta centers on plugins, which connect Claude to apps and tools, but it also says developers can add Claude as a sign-in option on the login page of their own app or website. The founder can therefore offer visitors their Claude account as a way in on his site. Developers add support by creating an app in Claude Console and following the steps in the docs. The sign-in handles account creation and login only.